Marking a measurement as a vital sign in FHIR R4 is done, in the `fhir-developer` skill's example, by taking the code `vital-signs` from the system `http://terminology.hl7.org/CodeSystem/observation-category` and linking the record to a patient:

```json
"category": [{"coding": [{"system": "http://terminology.hl7.org/CodeSystem/observation-category", "code": "vital-signs"}]}],
"subject": {"reference": "Patient/123"},
"effectiveDateTime": "2024-01-15T10:30:00Z"
```

The reading itself goes in `valueQuantity`. The resource that holds these elements is Observation, and the skill, part of Anthropic's Claude for Healthcare plugin, says in its resource examples reference that the fields it must have are `status` and `code`.